"Just look through my old conversations and find where that came from," an advisor tells Claude, pointing at a statement credited to CAIS in a client review document. He has held many threads with CAISey and assumes Claude will search them.

The CAIS cited-pages rules in the Claude for Financial Advisors plugin direct Claude elsewhere. Claude is told to take the citation ID and the session ID only from the document itself. The citation ID sits in the bracket `[CAIS citation <citation_id>: <document>, page <pages>]`, and the session ID is the last part of the link `https://members.caisgroup.com/caisey/<session ID>` for the thread that citation came from. The rules tell Claude never to look for either ID anywhere else, which means never listing, reading back or continuing the advisor's CAISey threads to find one.